A recruiting platform turns résumés into records with a name, a list of skills and years of experience. Its old method started the model's reply with an opening brace and hoped the rest would parse. The team is moving to Claude Sonnet 5.6, where that request returns a 400 error.

Starting the reply this way is called a prefill: an `assistant` message placed last in `messages`. The Claude API accepts it only on Claude 4.5 and earlier models. When the aim is JSON with a known shape, the feature to use is structured outputs, which make Claude's response follow a schema that the developer supplies.

In practice, the team removes the trailing `assistant` message, ends `messages` with the `user` message holding the résumé, and sets the schema through `output_config.format` in the Messages API request.